**Undoing a hand edit without making it worse**

While debugging something unrelated, an engineer at a sneaker-resale marketplace edited a grant on the company's Cloud Storage bucket. New objects stopped arriving, and he is trying to recall the old value so he can retype it.

The bucket holds Sealed Safety Data as customer-owned storage for Enterprise Frontier Safeguards (EFS, in beta). When changed grants or settings break it, the repair is to apply again with the same values as before. He checks that the plan destroys nothing.

Applying again covers grants and settings only. A deleted custom role needs `gcloud iam roles undelete` within 7 days, and a disabled key version needs `gcloud kms keys versions enable`, after `restore` if it's scheduled for destruction. For any other cause, he contacts his Anthropic account team.